The recent-news query of the `earnings-preview-single` skill, part of the S&P Global plugin in Anthropic's anthropics/financial-services repository, is marked "MANDATORY — do not skip". It is a Kensho Grounding `search`:

```
[TICKER] [company name] recent news developments
```

Claude records material news from the last 60 days: M&A, product launches, executive changes, regulatory actions, partnerships, legal developments, tariffs, or any event that could affect the upcoming earnings print or forward guidance. Each item is noted with its date, headline and potential earnings impact.